A conversation viewer for a research-assistant tool loops over saved messages and prints what each one says. It uses `BetaMessageParam` from the Anthropic Python SDK, and on v2 pyright starts complaining about `message["content"]`.

In v2, `BetaMessageParam` is a union of three role types, and one of them, `BetaSystemMessageParam`, makes `content` optional. The viewer can either read the key safely or rule out the system role first:

```python
content = message.get("content")

# or
if message["role"] != "system":
    content = message["content"]
```

A second rule may surface in the same file. The keys `clear_at` and `output_config` belong to `BetaSystemMessageParam` alone, so a user or assistant message can't have them. Both rules affect type checking only, and they concern the beta type rather than plain `MessageParam`.